An account health rating should match what support is really dealing with, and for that Claude Cowork needs to read the account's open tickets and the ones solved recently. Connecting Zendesk gives it that view; it is set up as a custom connector. The other two systems suggested for account tracking in Cowork are Salesforce and Google Drive.